The servers behind a podcast-transcript editor get their identity tokens from an OpenID Connect provider that the team runs itself. As they prepare to let studios pay for their own AI usage, they notice that their provider isn't among the identity providers Anthropic lists, and they wonder whether a migration is coming.

No migration is needed. In Linked billing, the beta Claude API feature where customers pay through their own Claude organization, the app's back end proves who it is with short-lived tokens from the developer's own identity provider. The mechanism is Workload Identity Federation.

A provider missing from the list can still be used, because any OpenID Connect provider can be registered as a federation issuer. The team registers theirs and keeps issuing tokens from it.